A slider on the admin page of a solar-panel installer's quoting tool will let staff move a running agent's spending ceiling. The developer building it asks whether the slider may go left as well as right, and where it has to stop.

It may go both ways. For a Claude Managed Agents session that has a budget (beta header `managed-agents-2026-04-01`), the cap can be updated to a higher or a lower figure. The only floor is the session's consumed list cost: the new `max_list_cost` has to be above it. If a session capped at $40.00 has consumed $18.00, then $25.00 qualifies, while $18.00 or $10.00 does not.

Each move is a `POST` to `https://api.anthropic.com/v1/sessions/$SESSION_ID`, with the amount in cents as an integer string:

```json
{ "budget": { "type": "limit", "max_list_cost": { "amount": "2500", "currency": "USD" } } }
```

The slider makes no sense for sessions created without a budget, since those can't gain one.